**I'm new to this setup and want Claude to look through our win-loss material in Klue. What tools does the Klue connector give it for that?**

The Klue connector for Claude has six win-loss tools, split between two kinds of content: transcripts and reports. Each kind has a search tool, a list tool and a get tool.

For win-loss transcripts:

```
klue-content_search_win_loss_transcripts
klue-content_list_win_loss_transcripts
klue-content_get_win_loss_transcript
```

For win-loss reports:

```
klue-content_search_win_loss_reports
klue-content_list_win_loss_reports
klue-content_get_win_loss_report
```

All six names start with `klue-content_`. Klue's marketplace listing says PMMs can use Klue's MCP to analyze win-loss patterns and competitive signals.